**Q: My always-on agent needs to check back on unanswered messages and also send a daily digest. Do I drop those future tasks into the event inbox?**

Keep them out of the inbox until they are due. Anthropic's guide "Building always-on agents" handles them with timers, which, together with the event inbox, let the agent be proactive. Timers generally come in two categories. A follow-up is a deadline the agent sets for itself, such as checking in on a reply. A schedule is a recurring task on a known cadence, such as a daily newsletter. Timers live in their own durable store, usually another database table, because the inbox should only hold events ready to be worked on. Both types can share a similar schema, but a schedule must also track its recurrence.